**Troubleshooting: later calls in a Claude API conversation are slow, and nothing reports an error**

*Symptom.* An application holds long conversations with the Claude API. Time to first token (TTFT, the wait before output begins) is poor on some calls after the first, and no exception reaches the code.

*First check: is a message thread in use?* A message thread lets each call after a conversation's first send only its new messages, through the `thread` field. Searching the codebase for that field is not conclusive, because an SDK helper or tool runner can add it on its own. Look at a request as it was actually sent.

*Possible cause: a continue that could not go on.* A continue is a follow-up call on an existing thread. When one cannot proceed, the whole conversation is sent again, and that path is slower than having no thread at all. An SDK helper may perform the resend, or drop the thread, without surfacing any error to the application.

*How to confirm it.* Request size reveals what the error handling does not.

1. Record the bytes of every request in a conversation.
2. Check the second request's bytes to confirm that the API accepted `thread`.
3. Count the large requests that occur after the conversation's first. Report that count next to every timing.

*How to read the timings afterwards.* Take TTFT over the calls after the first, and leave failed continues and retries in the sample, since excluding them would hide the slowdown under investigation. Put request bytes per call beside the seconds. Bytes vary far less than seconds do, which makes them the steadier signal.